**Q: We run Claude Sonnet 5.5 in a tool loop and plan to add a reminder after every tool result. If the system-message version doesn't stick, we can just switch to plain text in the user message, can't we?**

Switching forms won't solve it. The Claude API offers two cache-safe ways to deliver a per-turn reminder. One is a `role: "system"` message with `clear_at: "next_user_message"` (beta `mid-conversation-system-clear-at-2026-08-21`). The other is a `text` block placed after the `tool_result` blocks in the same user message.

Claude Sonnet 5.5 can ignore both kinds when they arrive after every tool result. On that model, don't attach a reminder to each tool result in either form.